A sales team that wants to handle leads, calls, WhatsApp, meetings, campaigns, reports and workspace setup by talking to Claude can do so if its CRM is Supersei. The user asks in plain language, and Claude carries out the work in the Supersei workspace. The connector that makes this possible is listed in the Claude marketplace on claude.com under the name Supersei CRM.